"A recommendation with no sensitivity check is a spreadsheet, not a decision" is the rule that makes one step mandatory in every design comparison. Under that rule Claude is instructed to identify the point at which the winning option changes, the criterion that really carries the decision, and any option that loses under every plausible set of weights. The instruction belongs to trade-study-report, a skill in the Claude for Manufacturing plugin, which treats the sensitivity analysis as always required.